**Q: Audio, chat and recording all happen inside a session, so in the Zoom Video SDK for Linux I fetch their controllers from the session object. Yes?**

No. Those controllers, called feature helpers, are obtained directly from the SDK object, the `IZoomVideoSDK*`. The session object is the route to users. The quick reference in the Zoom plugin's singleton-hierarchy guide lists eight getters on `sdk`: `getAudioHelper()`, `getVideoHelper()`, `getShareHelper()`, `getChatHelper()`, `getRecordingHelper()`, `getLiveStreamHelper()`, `getLiveTranscriptionHelper()` and `getCmdChannel()`. The last one breaks the naming habit, since it returns an `IZoomVideoSDKCmdChannel*`, the channel for custom command messaging between participants.

```cpp
IZoomVideoSDKAudioHelper* audio = sdk->getAudioHelper();
IZoomVideoSDKChatHelper* chat = sdk->getChatHelper();
IZoomVideoSDKRecordingHelper* rec = sdk->getRecordingHelper();
IZoomVideoSDKCmdChannel* cmd = sdk->getCmdChannel();
```